**Q: Is there anything I can't keep as a file under `ant apply`?**

Three things are not managed: credentials, uploaded files and sessions. The Anthropic CLI's `ant apply` handles Claude Managed Agents definitions, namely agents, environments, skills, memory stores, vaults and deployments. The other three have their own routes:

- **Credentials:** `ant apply` creates the vault container only. Add credentials with `ant beta:vaults:credentials create` or an SDK.
- **Uploaded files:** use `files upload` in `ant`, whose `--file` flag accepts a bare path.
- **Sessions:** these are created per task, usually by application code through an SDK. From a shell, use the agent and environment IDs recorded in `claude-lock.json`:

```sh
ant beta:sessions create --agent "$AGENT_ID" --environment-id "$ENV_ID" --title "Task"
```